A graduate student who pays nothing for Claude wants to make a conference poster and wonders whether she must upgrade. She need not: Anthropic includes Claude Design, its product for building a visual from a description, with every plan, Free included. Claude Slides, Claude Docs, Claude Whiteboards, and Claude Sheets also come with every plan.

Two conditions could affect her. Claude Whiteboards and Claude Sheets are rolling out now, so she may not see them yet. On the Free plan, boards can't be shared by link or invite.

Other plans add to the list. Paid plans add Claude Data, and Team and Enterprise plans also get Claude Motion. Anthropic's pricing page shows what is in each plan.